**Q: I think a Claude Code hook can check with me about a risky shell command instead of refusing it outright. True?**

True, and the Permission Confirmation pattern shows how. Found in "Common Hook Patterns", a reference in the hook-development skill of Anthropic's plugin-dev plugin, it is a prompt-based hook on the `PreToolUse` event with matcher `"Bash"`. The prompt receives the command through `$TOOL_INPUT.command`. If the command contains 'rm', 'delete', 'drop' or other destructive operations, the prompt says to return 'ask', to confirm with the user. Otherwise it says to return 'approve'.

```json
{
  "PreToolUse": [
    {
      "matcher": "Bash",
      "hooks": [
        {
          "type": "prompt",
          "prompt": "Command: $TOOL_INPUT.command. If command contains 'rm', 'delete', 'drop', or other destructive operations, return 'ask' to confirm with user. Otherwise 'approve'."
        }
      ]
    }
  ]
}
```